Reviewing a draft of a patient-education handout, a physical therapist finds herself typing, "the second box in the lower row, the one next to the picture, not the heading above it," just to ask for a small change.

Claude Design, Anthropic's beta tool for creating visuals with Claude, lets her point and talk instead. Nate Parrott, a product designer at Anthropic, describes the technique in his July 24, 2026 article: instead of writing a paragraph identifying which element you mean, click on it and speak. One condition applies, which is that dictation must be enabled on your device. With that on, select "comment" and click into the comment box. The spoken words appear in the comment box as if you were typing them. The click identifies the element, so the therapist only has to say what should change.